Preserving Claude's context is an effect of loading material only on demand, at the point when it becomes relevant, and this is how skills behave. The other pattern is to load definitions upfront and stay available at all times after a connection is made, which describes Model Context Protocol (MCP), the protocol linking Claude to third-party tools. Both loading patterns are listed in the comparison table of Anthropic's December 19, 2025 article about skills and MCP servers.